Suppose some grades in an eval run contain the key `accuracy` and others contain `tone`, and nobody declared a metric list. Claude Platform's hillclimb reporting can still work out what was graded: the union of the `grade` keys, here both names, supplies the metrics. The built-in `adapter.load()` performs this inference whenever `_state.json` omits `metrics`. Input on disk can be this loose because the hillclimb v2 schema is a specification of the adapter's output rather than a strict input format.